Front-end and mobile developers face different limits when calling the Claude API with the Anthropic TypeScript SDK. In a web browser the SDK is off by default, a choice made to keep API credentials from being exposed, although browsers do count among its listed runtimes. A React Native app has no support at this time. Anyone interested in a runtime outside the supported list can open or upvote an issue on GitHub at `anthropics/anthropic-sdk-typescript`.